Before she lists her lesson-planning plugin, Ingrid, a teacher who codes on weekends, wants to know who will see the files in her unfinished, non-public GitHub repository if she submits it now.

The developer portal for Anthropic's directory, at claude.ai/directory/manage, tells her at the point of submission. For a plugin in a private repository it shows **This repository is private.** and asks her to confirm two things about the repository's source: it is uploaded to Anthropic for automated scanning, and it is visible to Anthropic reviewers.

Agreeing to this source upload is one of three conditions for the portal to read a private repository. The others are that her connected GitHub account can push to the repository and that the Claude GitHub App is installed on it and connected to her Claude organization. Publishing the plugin later requires making the repository public.